Marisol sees a family doctor, a cardiologist and an outside lab, each with its own patient portal. Before appointments she copies numbers from all three into a notebook and tries to make sense of them.

The HealthEx connector for Claude replaces the notebook. It links Claude to her own health records, securely pulling data from all her care providers into one place, and it works through Claude's ability to use remote connectors. Once connected, she can type "Show me a summary of my health records," "Help me understand my most recent lab results," "What questions should I ask my doctor at my next visit?" or "What types of exercise would be best for me?"

HealthEx is available to Claude Pro, Max, and Ultra users in the United States. Claude helps her understand the records, while medical decisions stay with her physician.